**Planning question: our roadmap runs well into 2027, and one project depends on Claude Mythos 5. Has Anthropic committed to anything about how long the model stays around, and where would I find that in writing?**

Anthropic publishes retirement commitments for all Claude models on the "Model deprecations" page of the Claude Platform documentation, at https://platform.claude.com/docs/en/about-claude/model-deprecations. They appear there together with each model's lifecycle status, and Claude Mythos 5 is included.

For Claude Mythos 5, released June 9, 2026, retirement is listed as "Not sooner than June 9, 2027." Read that as the earliest possible date, not as a scheduled shutdown. Since your roadmap extends into that period, note also that Claude Mythos 5.2 is the current Mythos model, and a migration guide describes what changes when moving from Claude Mythos 5 to Claude Mythos 5.2.